**Onboarding note: editing web tool settings for our Managed Agents agents**

New teammates often ask where each setting for `web_search` and `web_fetch` lives when they edit a Claude Managed Agents agent in the Console. The settings are split between two places.

The agent form has controls for allow-lists and block-lists on the web tools, so domain changes can be made there. Two other settings, `user_location` and `max_content_tokens`, are entered in the agent's **Raw** view.

For a travel-planning agent focused on Lisbon, the search tool's entry in the `configs` array of `agent_toolset_20260401` could read:

```json
{
  "type": "web_search",
  "name": "web_search",
  "enabled": true,
  "user_location": { "type": "approximate", "city": "Lisbon", "timezone": "Europe/Lisbon" }
}
```

The location object always has `"type": "approximate"`, plus any mix of `city`, `region`, `country` and `timezone`. An object with only `type` is incomplete, because at least one optional field is required. Write `country` as two uppercase letters from ISO 3166-1, and give `timezone` as an IANA name.

`max_content_tokens` goes on the `web_fetch` entry instead. It takes a positive integer and bounds the fetched text that enters context, with no effect on binary content such as PDFs.

When a domain list breaks the domain list rules, the API rejects it with a 400 `invalid_request_error`. This happens on agent create and update, and also on a session create or update that includes `tools`. The message tells you where to look. In `allowed_domains.0: IP addresses are not supported...`, the prefix names the list and the number is a zero-based index, so `0` means the first domain.